**Q: We're building a chat UI on Claude Managed Agents. Say a user starts two long research jobs and then types "how's it going?" Can the agent answer before the jobs finish?**

Yes, when those jobs run as dynamic workflows. A dynamic workflow is a program that Claude writes to orchestrate many agents, and the server runs it in the background. Because the program passes context and results between agents without Claude's direct involvement, the main session thread is free to communicate with the user.

That thread can also check in on one running workflow or on several, then report their progress. Dynamic workflows belong to multiagent orchestration, a beta feature. The `multiagent_20261001` type enables them by default, and that type is unavailable on Amazon Bedrock.